A travel-booking assistant falls back to an older Claude model whenever its primary is unavailable. After seeing `model_binding_mismatch`, the developer is tempted to build a separate message history for each model.

On the Claude API with preserved thinking, where earlier `thinking` blocks are replayed with the conversation, that mismatch means the current model cannot read the earlier thinking. The history itself is fine, so the harness should send the same `messages` to every model. The one exception is `role: "system"` messages, which are left out for a model that rejects them.

What remains is a routing decision with two options. The developer can pin each conversation to the model that produced its thinking, so the reasoning stays in use. Alternatively, the team can keep the fallback and accept that the older model's turns run without the newer model's reasoning.